**Turning a method called `orders.get status` into a valid Claude tool**

Internal function labels often contain dots or spaces, and neither character is allowed when the function is exposed to Claude as a user-defined client tool. A form like `orders_get_status` works, provided it stays within 128 characters, because the Claude API requires the `name` field to match `^[a-zA-Z0-9_-]{1,128}$`. After renaming, add a plain text `description` and a JSON Schema `input_schema`, optionally include `input_examples`, and put the finished object in the request's top-level `tools` parameter.